Two questions decide how a Java program should construct its Claude API client. First, must one particular key be injected? Only then is it passed to the builder explicitly. Second, is the key unscoped, meaning not limited to one workspace? Then a workspace header goes on the client. When both answers are no, as preferred in local development where keys should not be hardcoded, the Anthropic Java SDK's default applies: `AnthropicOkHttpClient.fromEnv()`.

```java
AnthropicClient injected = AnthropicOkHttpClient.builder()
    .apiKey("your-api-key")
    .build();

AnthropicClient unscoped = AnthropicOkHttpClient.builder()
    .fromEnv()
    .putHeader("anthropic-workspace-id", "wrkspc_...")
    .build();

AnthropicClient standard = AnthropicOkHttpClient.fromEnv();
```